**Search on the Claude Tag Channels tab**

The search field on the **Channels** tab of Claude Tag's admin settings, at `claude.ai/admin-settings/claude-tag`, locates Slack channels in several ways. It matches channel names and channel IDs, and it also accepts a channel link that was copied from Slack and pasted in. Entering the name of a workspace brings up the channels in that workspace. From a result, an admin can open the channel's page and attach bundles of access to it.